`--dangerously-skip-permissions` is the Claude Code flag for fully unattended runs:

```bash
claude -p "<prompt>" --dangerously-skip-permissions
```

Isolation is mandatory: use a container, a VM, or the sandbox runtime. On Linux and macOS, run it as a non-root user. A few calls would still prompt in this mode, and in a `-p` run like this one they are denied instead. Cloud sessions ignore this mode from settings files.